Planning how long a product can stay on a legacy Opus model requires a date before which retirement won't happen. One such date is September 22, 2027, which falls a year after a release on September 22, 2026. The model with this pair of dates is Claude Opus 5.5, and the 2027 date is the earliest possible retirement, not a scheduled one.